Sharing a namespace with the Helm release is no guarantee that an MCP server stays allowed under the egress policy of a Claude Enterprise MCP tunnel. The default rule for pods in the release's namespace lasts only while no server has been listed. From the first entry on, every one of your servers needs its own, written like `{cidr: 10.0.12.7/32, port: 9000}` or `{labels: {app: docs-mcp}, namespace: docs, port: 8080}`. The list is `networkPolicy.egress.mcpServers` in `values.yaml`.